# Questions and Answers on Missing Inputs in modernize-preflight

These answers concern the `modernize-preflight` command of the code-modernization plugin for Claude Code, which rates each later command Ready, Ready-with-gaps or Not ready for the code in `legacy/$system`.

**Our repository has no JCL or scheduler definitions. Does that matter?**
It does. The command says that without deployment and config descriptors (JCL, CICS CSD, `web.xml` or route configs, cron and scheduler definitions), the system's entry points and the join between code and storage are guesswork.

**Is production telemetry required?**
It belongs to Check 5, titled Optional context. A connected APM MCP server, or batch logs and runtime exports, enables the runtime overlay in `assess`.

**Why does preflight ask about git?**
Check 5 also asks whether the code is under git with real history, because change frequency sharpens risk ranking.

**What do `assess`, `map` and `extract-rules` need?**
They need Check 1 (stack detection) and Check 2 (analysis tooling) mostly green, along with few missing includes.

**The legacy toolchain check is red. Are `transform` and `reimagine` blocked?**
No, that counts as Ready-with-gaps. Equivalence falls back to recorded traces in place of dual execution, which is normal for code with no local runtime. Both commands do need Check 3 (build toolchain) green for the target stack.

**What about `brief` and `harden`?**
`brief` requires no tooling, only the discovery artifacts, with `DELTA_CATALOG.md` added for a same-stack uplift. `harden` depends on Check 2 plus any stack-specific SAST tooling found.